On his first day at a logistics startup, a junior engineer is asked to add Claude to the company's Python backend. He opens a terminal and hesitates, since he does not know what name to give pip and is tempted to guess something with "claude" in it.

What he needs is the Anthropic SDK for Python, the library that gives Python applications access to the Claude API. It is published on PyPI, the Python package index, under the name `anthropic`, and one command installs it:

```sh
pip install anthropic
```

The SDK requires Python 3.10 or later, so he should run the command in an environment that meets that requirement. The name used for installing is also the name used for importing, and his code can then begin with `from anthropic import Anthropic`.